**`useAutoModeDuringPlan`, `syncClaudeAiSkills` and `syncClaudeAiPlugins`**

`useAutoModeDuringPlan`, `syncClaudeAiSkills` and `syncClaudeAiPlugins` follow one exception in Claude Code: `false` is honored even when the winning managed source sets `true`. It counts from any managed source, the `--settings` flag, `~/.claude/settings.json`, or `.claude/settings.local.json`. Claude Code ignores a `false` placed in the shared `.claude/settings.json`. For `useAutoModeDuringPlan` there is a further caveat: in some cases a user or local `false` doesn't apply.

```json
{
  "syncClaudeAiSkills": false,
  "syncClaudeAiPlugins": false
}
```